In a code-review bot, an Opus model examines the diff and a second model answers the author's replies in the same conversation. The developer wants the second model to reuse the reviewer's reasoning. Preserved thinking, the Claude feature that determines which returned thinking blocks a model can use, makes the Opus version decisive.

Among models with preserved thinking, only Claude Opus 5.6 reads blocks written by Claude Opus 5.6. Blocks from Claude Opus 5.5 or Claude Opus 5 travel further: Claude Fable 5.2, Claude Mythos 5.2, Claude Fable 5.1, Claude Mythos 5.1, Opus 5.6, Opus 5.5, and Claude Sonnet 5.6 all read them. Claude Sonnet 5.5 and Claude Haiku 5.5 do not.

So reviewing on Opus 5.5 and replying on Sonnet 5.6 keeps the reasoning. Change the model ID and send the full history. A review on Opus 5.6 needs replies on Opus 5.6.